One mistake to avoid in Go is trusting tool input simply because a schema was declared. A unit-conversion tool might define a numeric amount and a target unit, and its handler might use both without looking. Under the beta streaming tool runner of the Claude API Go SDK, that assumption fails for a tool with `EagerInputStreaming` set: nothing in the runner checks the input against the tool's `InputSchema()`, which leaves the handler responsible for confirming the amount and the unit.